# Review Checklist for Skill Text Under the Small-Business Plugin's Neutrality Rule

Anthropic's small-business plugin applies its connector neutrality rule, `shared/connector-neutrality.md`, to every skill, command, reference file and onboarding flow. The rule says that connectors in one category (ledgers, CRMs, mailboxes) are peers. These questions help decide whether a draft complies.

**1. Does the text rank connectors of the same category?** Search for the terms the rule says to avoid between them: default, primary, takes precedence, fallback (as a vendor label), alternate, alternative, lesser, backup path, the one most owners use, preferred. If one of them sets a connector above or below its peer, rewrite the sentence.

**2. Are the options in the required order?** The sequence is "We have it, or we connect it, or we fall back." It should appear once, with the trade-off given in one line. Repeating it or reordering it departs from the rule.

**3. Does a missing tool lead to a pitch?** If the draft suggests a competing tool because the plugin's own is missing, remove the suggestion. The rule says never to do this.

**4. Has an approval step disappeared?** If so, restore it. Approval gates are unchanged by neutrality, and each write still waits for the owner's yes. In the rule's words, "neutral does not mean permissive."

**5. Does the skill cover a single country's tax regime?** If it does, the text must say so, as `shared/currency-and-locale.md` covers. Keep that sentence, because the rule counts it as a statement of scope and not as a ranking of vendors.

Questions 1 to 3 check what the rule requires. Questions 4 and 5 check the two things that the rule explicitly leaves as they were.